**Q: I maintain an open-source library, and my users bring their own platform. Which Claude models can I offer as safe defaults for programmatic tool calling?**

Fifteen models support programmatic tool calling (Claude calling your tools from code in a code execution container) on every platform that offers it:

- Claude Fable 5.2, 5.1, and 5
- Claude Opus 5.6, 5.5, 5, 4.8, 4.7, 4.6, and 4.5
- Claude Sonnet 5.6, 5.5, 5, and 4.6
- Claude Haiku 5.5

Each one is listed for the Messages API on the Claude API, Claude Platform on AWS, Claude Models on Google Cloud (Anthropic managed), and Microsoft Foundry (hosted on Anthropic). Claude Mythos models make poor defaults here, since Claude Platform on AWS lists none of them. The feature also requires the code execution tool at `code_execution_20260120` or later.